**The AI use policy note to staff**

The staff note in Claude Academy's nonprofit tutorial announces a new AI use policy on the day Claude invitations go out. It links the policy, tells staff to use the organization's Claude account instead of personal AI tools, includes the "you said, we decided" paragraph showing how staff input shaped the policy, and names the policy owner and support route. Its line about asking Claude "can I use Claude for this?" is dropped if the Claude for Nonprofits plugin isn't on. The message is then repeated at the next all-staff meeting, raised by managers with teams, and the policy is pinned where staff already look.